**Why a verified session token doesn't equal the creator signing in**

Any code Claude runs in a self-hosted Claude Code session can read the session's environment variables, and so can every tool and MCP server the session launches. Each of them can therefore present the session's bearer credential. A service that verifies it learns who created the session, a user or the organization's service identity, but should not conclude that this creator authenticated directly. The credential in question is the JWT in `CLAUDE_CODE_SESSION_ACCESS_TOKEN`, issued in self-hosted environments, a public beta on Team and Enterprise plans.